"Can I add a field so Claude tells me which station a command is for?" The question comes from a developer whose weather-station network lets Claude run maintenance commands. His plan is to write his own tool called `"bash"`, with a JSON Schema holding a command and a station number.

That plan would not give him the Claude API bash tool. A custom tool that happens to be named `"bash"` is treated as a user-defined tool and lacks the built-in behavior. The real bash tool is Anthropic-defined and schema-less: its input schema is built into the model and cannot be modified, so the extra field cannot be added. It is declared by `type` and `name`, with no `input_schema`:

```json
{"type": "bash_20250124", "name": "bash"}
```

The same rule covers the text editor tool, `{"type": "text_editor_20250728", "name": "str_replace_based_edit_tool"}`, whose inputs are equally fixed and which also takes no `input_schema`.